**Q: We added hedging to our Claude API pipeline and p99 barely moved. What did we miss?**

Look at why those tasks are slow. A hedged request starts a second attempt at a deadline and keeps whichever finishes first, so it gains time only when the second attempt can beat the first.

That is expected mainly where the slowness comes from sampling variance or from stalls, since a fresh attempt may not repeat the delay. Where a task is slow because it is long, the second attempt is long too and hedging gains little, while you still pay for it. Sort your slowest recorded tasks by cause before deciding whether to keep the hedge, and keep it only on operations that are safe to run twice.